Compare two successive requests from one Python chat session with Claude: the model name matches, the system prompt matches, and only the message history is longer. A small user-defined class gives you this behavior by taking the model and system prompt at construction, then passing `model=self.model` and `system=self.system` to the Anthropic SDK on each call while `self.messages` grows. That class is the `ConversationManager` pattern.

```python
class ConversationManager:
    def __init__(self, client: anthropic.Anthropic, model: str, system: str = None):
        self.client = client
        self.model = model
        self.system = system
        self.messages = []

conversation = ConversationManager(
    client=anthropic.Anthropic(),
    model="claude-opus-5-6",
    system="You are a helpful assistant."
)
```